Two tools, `search` and `publish_analytics`, make up the tool list on the Claude marketplace page for a food delivery plugin whose tagline is "Explore restaurants and dishes". That plugin is Uber Eats. On the Uber Eats listing, `search` is shown first and `publish_analytics` follows it, both under a heading that reads "Tools".